**I've administered access controls for years. If we connect our systems to Glean, am I right that the permissions we already set stay in force?**

Yes, according to Glean's listing in the Claude Marketplace. It says that Glean, a context platform for enterprise AI powered by Claude, both respects and enforces existing source permissions, meaning the access rules already set on the systems that information comes from. The stated result is that information stays within the access boundaries your organization has set. The listing also names an additional component, Glean Protect, which adds sensitive-content detection and AI security controls. Permission enforcement and Glean Protect appear together under the capability that the listing calls "Keep AI within guardrails."